**How a slow schedule breaks page-severity cadence in the On-Call Kit**

A page-severity incident can't get its tight cadence if the schedule that triggers the weather skill runs slower than the fastest target gap. With the On-Call Kit template's placeholder gaps of 10 minutes during such an incident and 60 minutes when quiet, the schedule must be no slower than 10 minutes. The rule is to schedule at the tightest cadence the team would ever want and let the skill's cadence guard skip unneeded firings. It governs the schedule interval of the weather report routine in anthropics/oncall-kit.